**Making Claude Cowork keep your hiring standards**

Once an intake in Claude Cowork has gone the way you want, your practices can carry into later runs. It takes a few minutes of conversation, and there are two routes. One is to ask Cowork to turn the work done so far in the task into a new skill. The other is to ask it to edit an existing plugin skill with your feedback, which for a new-role intake means `/recruiting-pipeline` in the Human Resources plugin.